**Q: Anthropic Terraform provider, Claude Tag channel data source. What's inside the `slack_channel` source level?**

One read-only string, `slack_channel_id`. It is the channel's identifier and starts with `slch_`. In the `anthropic_beta_claude_tag_slack_channel` data source, the `sources` block reports which settings level each setting's value comes from, and `slack_channel` is one of those levels. You find it at paths such as `sources.guest_policy.slack_channel` and `sources.instructions.slack_channel`, with the same single attribute in both.

Watch the name, because it is reused with a different meaning. The `slack_channel_id` argument inside `find_one_by` takes Slack's own identifier for a channel, the kind that starts with `C` or `G`. The one under the `slack_channel` source level carries the `slch_` prefix instead. The provider, `anthropics/anthropic`, is in public beta.